**Briefing: the tools in the Mem0 integration for Claude**

Mem0 is a memory integration for Claude, offered through the Claude marketplace. It runs as a cloud-hosted service, so no local install is required. Its marketplace listing names 11 tools, given here in the order in which they appear:

```
add_memory
search_memories
get_memories
get_memory
update_memory
delete_memory
delete_all_memories
list_entities
delete_entities
list_events
get_event_status
```

Sorted by name, the tools fall into three groups. Seven names contain "memory" or "memories": `add_memory`, `search_memories`, `get_memories`, `get_memory`, `update_memory`, `delete_memory` and `delete_all_memories`. Two contain "entities": `list_entities` and `delete_entities`. The remaining two contain "event" or "events": `list_events` and `get_event_status`.

Some names differ only slightly and should be read with care. `get_memory` and `get_memories` are separate tools, one singular and one plural. Three different tools begin with "delete": `delete_memory`, `delete_all_memories` and `delete_entities`.

The listing describes what Claude does with Mem0 connected in four verbs: store, search, update and forget. Claude can store user preferences, project context and conversation history. As new information arrives, it can then search those memories, update them or forget them. Two of those verbs recur directly in the tool names, in `search_memories` and `update_memory`.